Solutions consultant Yusuf plans to repeat a few points from a generated customer plan in front of the customer's team. He wants to know whether those points are supposed to rest on records or might be plausible guesses.

The `generate-account-plan` command in the partner-built Common Room plugin, in Anthropic's `anthropics/knowledge-work-plugins` repository, gives Claude a direct rule after its output template: "Ground every insight in actual data. Flag explicitly when data is thin or unavailable."

The rule has two halves. Each insight is to rest on data gathered for the account, such as signals, CRM data, scores or activity. Where that data is limited or missing, the plan is to say so outright. In practice, Yusuf can read the plan for those flags first and treat the flagged areas as the places where little or nothing is known about the account.